Spending on a support-ticket triage service jumped this morning, and the on-call engineer sees only a lumped total in AWS Cost Explorer. For Claude Platform on AWS, Cost Explorer shows aggregated Claude Consumption Units (CCUs), the $0.01 USD unit used for marketplace invoicing. The detailed view is in another place: the Claude Console provides a real-time cost breakdown, and Claude Platform on AWS customers reach it through the AWS Console. The engineer should open the Claude Console that way to investigate the jump, and keep Cost Explorer for the overall CCU figure. If a sister team runs a similar service on Claude in Microsoft Foundry, its cost visibility comes from Azure Cost Management, which shows aggregated CCU.